During code review at a company that generates museum audio tours with `claude-opus-5`, one line draws a comment: the loop continues a cut-off tour whenever the status is anything other than "unavailable".

The test is backwards for Resumable Messages, the beta behind the header `resumption-2026-10-08`. Not every stop comes with a resumption token. `stop_details.resumption` can be `unavailable` or, at a refusal, `available_on_other_model`, and new types can be added. The Python code should look for `available` in the parsed JSON:

```python
resumption = response["stop_details"].get("resumption") or {}
if resumption.get("type") == "available":
    token = resumption["token"]
else:
    reason = response["stop_reason"]
```

With no token, `stop_reason` decides the next step. A value such as `end_turn` means that the turn ended. `max_tokens`, `server_timeout` and `pause_turn` can each arrive without a token, and a turn that has none still has a way to be continued.

On Amazon Bedrock, AWS GovCloud and Converse are unsupported.